**Our agents seem flaky this week. Where in the Claude Console do I check their health? We use Claude Managed Agents on Claude Platform on AWS.**

Work from wide to narrow. **Agents overview** covers the agents in a workspace, with session counts, error rates, and active time. For one suspect agent, open it on the **Agents** page and use its **Observability** tab, which holds that agent's session analytics. To inspect particular runs, go to **Sessions** for agent sessions and their event history.

Access control differs among the three. The **Observability** tab and **Agents overview** (apart from its list of agents) don't pass through the AWS gateway, so they bypass IAM action checks. **Sessions** does use the gateway, where IAM actions apply.